An agent in Claude Managed Agents can be pinned to an inference geo, yet a session that overrides the model loses that pin unless the override restates it. The whole `model` object is swapped out, and with no geo in the replacement the session uses the workspace default. Any geo that the override does name takes effect and is checked against the workspace's `allowed_inference_geos` when the session is created. The field to include is `inference_geo`, within the `model` object of `agent_with_overrides`.